**Specification: a transcript viewer for Messages API tool loops**

This viewer prints the JSON bodies of a Claude Messages API tool loop, in which Claude calls a tool and the application returns the result in a further request. The reference input is Anthropic's weather example, run on `claude-opus-5-6`.

**Requirement 1: accept two shapes of `content`.** A message's `content` may be a plain string, like the question "What should I pack for Lands End today?", or an array of blocks that each have a `type`. The example contains `thinking`, `tool_use`, `tool_result` and `text` blocks. In plain Python, with no SDK:

```python
def describe(message):
    content = message["content"]
    if isinstance(content, str):
        return [content]
    return [block["type"] for block in content]
```

**Requirement 2: label each response by `stop_reason`.** Show `tool_use` as "another request needed" and `end_turn` as "loop ended". Print any other value verbatim, because the API defines more stop reasons than these two.

**Requirement 3: show `usage` per response.** The example reads 610 `input_tokens` and 74 `output_tokens` first, then 720 and 41. The viewer should present the larger second input as expected, since that request is billed for the tool, the question, the call and the result.

**Acceptance case.** After the `get_weather` result "Morning fog, then sun. High of 64°F, wind 15 mph." has been sent, this response comes back:

```json
{
  "id": "msg_018gCsTGsXkYJVqYPxTgDHBU",
  "role": "assistant",
  "content": [{ "type": "text", "text": "Bring a windbreaker, sunglasses, and water." }],
  "model": "claude-opus-5-6",
  "stop_reason": "end_turn",
  "usage": { "input_tokens": 720, "output_tokens": 41 }
}
```

The viewer passes if it lists one `text` block, marks the loop as ended, and shows that this message `id` differs from the first response's `msg_014p7gG3wDgGV9EUtLvnow3U`.